The OAuth flow for the MCP connector, a beta feature of the Claude Messages API that reaches remote Model Context Protocol (MCP) servers without a separate MCP client, is run by the developer. It has to be finished before the API is called, because the request carries the resulting access token in the server definition's `authorization_token` parameter. Renewal is also the developer's task: refresh the token as needed and send the current value.